"Service tiers" names a legacy feature of the Claude API. Anthropic's three tiers (Priority Tier, Standard and Batch) give an application a way to balance availability, performance and predictable costs against what it needs. Two warnings come with the feature: it is legacy, and Priority Tier capacity commitments are no longer available for purchase. Organizations that already hold a commitment may keep using Priority Tier through their contract end date.